The session-outputs mechanism in Claude Managed Agents (beta) serves ordinary sessions and outcome sessions alike. It has two parts: the directory `/mnt/session/outputs/`, where the agent writes files, and the Files API, which fetches them with `scope_id=session.id` once the session is idle. An outcome, a goal graded against a rubric, adds no artifact channel of its own. The mechanism's conditions carry over as well: self-hosted sandboxes have no such directory, and `files.list` needs the `managed-agents-2026-04-01` header for `scope_id`.